`awk '/^[[:space:]]*eyJ/{print $1; exit}'` extracts the token line from the default output of `spire-agent api fetch jwt`. It is the fallback for SPIRE versions with no `-output` flag, where the command prints a labeled block. Versions that have the flag can emit a JSON array of two elements, the SVID response followed by the bundle response, and `jq` takes the bare JWT-SVID (the workload's signed token) from it for checking Claude API federation:

```bash
spire-agent api fetch jwt \
  -audience https://api.anthropic.com \
  -socketPath /run/spire/sockets/agent.sock \
  -output json \
 | jq -r '.[0].svids[0].svid'
```